**`stop_reason`, `user_system_prompt`, `claude_code.at_mention` and other OpenTelemetry additions**

`stop_reason`, `gen_ai.response.finish_reasons` and `user_system_prompt` were added to Claude Code's OpenTelemetry LLM request spans in version 2.1.121 (April 28, 2026). Of the three, `user_system_prompt` is gated behind `OTEL_LOG_USER_PROMPTS`. Version 2.1.122, released the same day, added `claude_code.at_mention`, a log event for `@`-mention resolution. It also began emitting numeric attributes on the `api_request` and `api_error` log events as numbers instead of strings.